Estimating the cost of a request that summarizes a long Claude Haiku 5.5 conversation takes two prompt sizes: the one the summary was written from and the one behind the reply. Each size sets the price of its own part, which matters because this model charges more for prompts above 100,000 tokens. In Anthropic's October 21, 2026 Messages API test, all 3 summaries per session exceeded that size at the default 150,000-token trigger. This separate pricing applied to compaction at a token threshold.